**Making and sharing a design, deck, or document with Claude**

When someone wants Claude's help producing a deck, a document, or a design, and then wants to share the result, the feature to use is artifacts. Availability can depend on the plan's administration. For people on a Team or Enterprise plan, whether they have designs, decks, and documents at all is a decision that rests with their admin.